**`anthropic.types.beta` and `@anthropic-ai/sdk/resources/beta`**

`anthropic.types.beta` in Anthropic's Python SDK and `@anthropic-ai/sdk/resources/beta` in the TypeScript SDK hold every input type for the beta computer toolset, the class-based way to run Claude's computer use tool. That includes the types for the four tools without input fields, which are `screenshot`, `cursor_position`, `left_mouse_down` and `left_mouse_up`.

```python
from anthropic.types.beta import (
    BetaComputerCursorPositionInput,
    BetaComputerKeyInput,
    BetaComputerScreenshotInput,
)
```

`BetaComputerScreenshotInput` and `BetaComputerCursorPositionInput` belong to fieldless tools, while `BetaComputerKeyInput` has fields such as `text`. All of them annotate the `input` parameter of a tool method.